**Which marketplace IDs are valid targets when creating a plugin, and what do I get back for a bad one?**

In the Claude Enterprise Plugins API, `marketplace_id` on `POST /v1/organizations/plugins` is optional and has to identify an organization-owned `manual` marketplace. Leave it out and the plugin lands in your organization's library marketplace, which is created the first time it's used. Wrong targets fail in three ways:

- `403`: the ID belongs to a member's personal marketplace.
- `404`: the ID isn't one of your organization's marketplaces. Look up the correct one with `GET /v1/organizations/plugin_marketplaces`.
- `400`: the marketplace is synchronized from Git, or it already contains 1,000 plugins. Choose a different `manual` marketplace, or make the change in the repository instead.